Exploitability can be confirmed by a working exploit, but it cannot be ruled out by the lack of one. When a verifying agent builds a reproducible proof of concept and it runs successfully, the finding is real; when the agent cannot get one to work, the finding has not thereby been shown to be a false positive. Asking the verifier for such a proof is advised only where a sandbox reproduces production well enough. Anthropic sets out this asymmetry in its May 2026 guide "Using LLMs to secure source code."